**Q: So emails from social-content-engine never get a Canva design, not even a quick preview?**

Correct. Emails from the social-content-engine skill in Anthropic's small-business plugin are text-only, and Canva is entirely out of scope for the email path. The skill's gotchas file explains that Canva email-template autofill produces placeholder graphics, such as stock landscapes and blank rectangles, in service-grid tiles, and that variation thumbnails fail to render in chat. Generating even one Canva email design breaks the rule. That includes softer versions, which the file also lists as forbidden, such as "I'll generate the email template just to give you a visual reference" and "I found an email template that might work, want to preview it?"